Rahul operates a maintenance agent that upgrades dependencies, runs shell commands and fetches pages for hours. Approving each step by hand defeats the purpose, but switching off all checks makes him uneasy. He has started writing his own list of dangerous command patterns.

The `"auto"` permission mode of the Claude Agent SDK addresses this middle ground. A model classifier reviews actions such as shell commands and network requests, and it allows or blocks each action that it reviews. The mode is intended for autonomous agents that should still have safety guardrails on tool use.

Rahul sets `permissionMode` to `"auto"` in his TypeScript `Options`, or `permission_mode` on `ClaudeAgentOptions` in Python, after checking auto mode's availability for his setup. The SDK evaluates the mode together with his allow and deny rules, and tools in `disallowedTools` stay blocked regardless of other settings.